**I ran `/fast` in Claude Code yesterday on Agent Platform and today it's off again. Doesn't it stick?**

Not on Google Cloud's Agent Platform. Persistence across sessions is the default on the Anthropic API, but on Agent Platform you run `/fast` in each interactive session to turn on fast mode, the faster configuration billed at a higher rate per token.

In the terminal, the steps are:

1. Open `/model` and select Opus 5.6 or Fable 5.2.
2. Run `/fast`.

If the session is on a model that lacks fast mode on Agent Platform, `/fast` switches you to one of those two. Opus 5.6 requires Claude Code v2.1.354 or later and Fable 5.2 requires v2.1.322 or later, and the model must run in the global region or the US or EU multi-region.